A developer at a gardening supply company is building an agent that answers planting questions, and she wants a say in which websites it draws on when it looks something up. Her agent runs on Claude Managed Agents.

Anthropic announced the control she needs in the Claude changelog on August 19, 2026, under the title "Choose which websites a Claude Managed Agents agent can read." The entry lists its account type as API.

The control works through domains. A developer sets allowed domains or blocked domains on two of the agent's tools, web search and web fetch. The parameters are named `allowed_domains` and `blocked_domains`, and the tools are named `web_search` and `web_fetch`. She could list the horticulture sites she trusts as allowed domains, or list the sites she finds unreliable as blocked domains.